**Accepting less isolation to get sandboxes running**

Hardware or node images sometimes rule out both gVisor and Kata. An EKS, AKS or generic Kubernetes cluster in that position still has a way to host self-hosted Claude Managed Agents, at a cost: each sandbox uses its node's kernel, so agent code is less isolated than it would be under a sandboxed runtime. The option that makes this trade is running the sandboxes under `runc`.